**To match the backup, shouldn't I just put the old encryption key back into `CMA_STORE__CREDENTIALS_ENCRYPTION_KEY`? We're restoring self-hosted Claude Managed Agents and rotated the key in between.**

No. When the encryption key has been rotated since the backup, the server needs two keys, and the backup-era one belongs in a different variable. Keep the newest key in `CMA_STORE__CREDENTIALS_ENCRYPTION_KEY`. The key that the server had when you took the backup goes in `CMA_STORE__CREDENTIALS_ENCRYPTION_KEYS_RETIRING`.

```bash
CMA_STORE__CREDENTIALS_ENCRYPTION_KEY=<newest key>
CMA_STORE__CREDENTIALS_ENCRYPTION_KEYS_RETIRING=<key at backup time>
```

Put both values in the server's Secret or its `.env` file, whichever your deployment uses, before you start the old server. The two-key setup applies only if a rotation happened after the backup.